`AnthropicVertexClient` in C# and `VertexBackend` in Java give the Anthropic client SDK its support for Claude Models on Google Cloud (Google managed). C# gets its client from one package:

```bash
dotnet add package Anthropic.Vertex
```

Java needs a pair of artifacts from group `com.anthropic`, `anthropic-java` and `anthropic-java-vertex`, each at version 3.27.0. They can be declared in Maven or Gradle; the Gradle form is:

```kotlin
implementation("com.anthropic:anthropic-java:3.27.0")
implementation("com.anthropic:anthropic-java-vertex:3.27.0")
```